**Working with files that live on a lab machine**

A microscopy technician keeps his image sets on a workstation beside the instrument. His workaround has been to pick a few files, copy them to a laptop, and attach them to a chat, which leaves most of the data out.

Claude Science can run code on a user's own compute. If the technician connects a server, lab machine, or cluster, code can use the files where they are, so he doesn't have to attach them.

Some material still ends up in the chat. The chat saves what Claude reads or copies from the connected machine, what the code prints, and figures and previews of new files. One limit affects checking as well: auto-review, the Claude Science option that has Claude check its work after running code, can't always open files on a user's own compute.